Volunteers at a community theater upload scripts to a rehearsal app, browse what is there, and discard drafts. A settings screen also shows which Claude models are available. The developer has been running it all on a personal admin role and wants a narrower one.

On Claude Platform on AWS, each route maps to an AWS IAM action. Uploading (`POST /v1/files`) needs `CreateFile`, browsing (`GET /v1/files`) needs `ListFiles`, and discarding (`DELETE /v1/files/{id}`) needs `DeleteFile`. The settings screen calls `GET /v1/models`, which needs `ListModels`. Looking up one model with `GET /v1/models/{id}` would need `GetModel` instead.

```text
aws-external-anthropic:CreateFile
aws-external-anthropic:ListFiles
aws-external-anthropic:DeleteFile
aws-external-anthropic:ListModels
```

These four actions cover the file handling and the model list. Sending prompts with `POST /v1/messages` is authorized separately, by `CreateInference`.